**Tool design in the mcp-builder checklist for MCP TypeScript SDK v2**

A Model Context Protocol (MCP) server offers tools that a client can call. Anthropic's mcp-builder skill, in the anthropics/skills repository, closes its Node/TypeScript guide for SDK v2 with a quality checklist, and the first group of items concerns how those tools are designed.

Scope comes first. A tool set should let a caller carry out complete workflows, and should be more than a wrapper around each API endpoint. Names are written in snake_case and begin with a service prefix, as in `example_search_users`. Three pieces of metadata belong on every tool: a `title`, a `description` that says when to use the tool, and correct `annotations`.

Inputs are declared as Zod object schemas. The checklist expects constraints on them and `.describe()` text. Where unknown arguments should be rejected, the schema is built with `z.strictObject`.

Output size is handled in two ways. Tools that list or search accept `limit` and `offset` for pagination and return `next_offset`. Responses are kept under `CHARACTER_LIMIT`, and the stated method is to return fewer items.

The shape of a result has rules as well. When a result carries `structuredContent`, the same data should also appear serialized as JSON text. An `outputSchema` is reserved for tools whose output is always JSON. When a call fails, the error message should tell the caller both what went wrong and how to recover.